**Privileged, sanitized, or both**

A privileged header does not protect a document pasted into a place outside the privilege circle, so adding one quietly and then helping share the text is the behavior that Anthropic's Privacy Counsel plugin in anthropics/claude-for-legal tells Claude to avoid. The instruction is instead to raise the issue and let the user choose among three options: a sanitized version suited to the wider channel, a privileged version kept to legal, or the two together. This rule belongs to the destination check of the `use-case-triage` skill.